**Q: I've been wiring up my listeners before calling `startVideo` in a Zoom Contact Center integration. Is that the recommended order?**

Yes, that matches the lifecycle in the `build-zoom-contact-center-app` skill, part of the partner-built Zoom plugin in the anthropics/knowledge-work-plugins repository. Step four of its seven steps is "Register listeners/delegates before user interaction." Step five then starts the flow.

The skill names three ways to start a flow: `fetchUI`, `startVideo`, or the web SDK open/show path. Whichever one an integration uses, registration of listeners or delegates comes first in the sequence. Handling engagement state changes and context switching is the step that follows the start of the flow.